The `match.claims` map on a Claude API Workload Identity Federation rule should list token claims that identify the workload: its repository, the owner, the branch or environment, and the event behind the run. Choose ID-bearing claims where you can, since a name can be reused after a rename or deletion. For GitHub Actions, `repository_id` is the claim that identifies your repository. In the Anthropic Terraform provider:

```hcl
match = {
  claims = {
    repository_id       = var.github_repository_id
    repository_owner_id = var.github_repository_owner_id
    ref                 = "refs/heads/main"
    event_name          = "push"
  }
}
```